Exit codes control the result of a PreToolUse hook, the Claude Code hook that runs before a tool call. Exit code 0 means proceed normally. Exit code 2 blocks the action, and the hook's stderr message is fed back to Claude so it knows why it was blocked and can adjust. Any other exit code counts as a non-blocking error: it is shown to you, but it doesn't stop anything.